**Q: I assumed Vambe's Claude-based product was still a pilot with a few dozen customers. Is that about right?**

No, the reported number is much larger. The Claude Platform customer case study on Vambe, a Chilean conversational AI startup, put the figure at more than 1,500 businesses across Latin America. Those businesses used Vambe's Claude-powered platform to automate their sales conversations on WhatsApp and Instagram. The count is as of the case study, and it is given as "1,500+ businesses". Vambe's target market is mid-sized companies, and the case study mentions customers in the automotive, healthcare, e-commerce and retail, and education sectors.